The admin page at a garden-centre chain prints "standard setting" for two different situations, so store managers can't tell whether head office picked a value for Claude or nobody did.

The Claude Tag API, in beta for Claude Enterprise organizations only, separates the cases in `sources`, the field that names where each setting's value comes from. The type `slack_default` means the organization's Slack defaults supply the value; an organization owner changes those in claude.ai, not through the API. The type `default` means the built-in default applies because no level sets the setting, as with `true` for `enabled` or `{"type": "restrict"}` for `guest_policy`.

Neither type has an ID field, so the page has nothing to link by ID. It can read with `include_inherited=true` and show two labels, such as "chosen by head office" and "built in".